Some work has no clear path at the outset. The useful move there is to be open about the ambiguity, explain the question and its importance, and let Claude suggest a few directions ahead of any decision on execution. Work that is large and complex calls for another adjustment: requesting a plan outline first and agreeing on the approach before Claude begins. These are two variations on the standard way of writing a request to Claude Tag.